**I'd understood that a vault credential in Claude Managed Agents goes either in the headers or in the body, never the two together. My agent's target API wants it in each. Am I stuck?**

You have a "both" option. On June 30, 2026, Claude Managed Agents vaults gained an `injection_location` setting on environment variable credentials. It controlled where the credential's value was substituted into the agent's outbound requests, with three possibilities: the request headers, the request body, or both.

The substitution happened at egress, meaning as the agent's request went out. The setting was announced for environment variable credentials specifically, so store this key as that credential type and set `injection_location` so that it covers headers and body.